A home-renovation advisor holds conversations that last for weeks, so all of its requests share settings that shrink old context. For quick price questions on Claude Haiku 5.5, the developer sets `"thinking": {"type": "disabled"}`, and those calls start returning a 400 error.

The shared `context_management` settings include thinking block clearing, and the Claude API returns a 400 error for it when thinking is off. The quick path must either leave that clearing out or keep thinking on. Claude Haiku 5.5 also accepts `"disabled"` only at `high` effort or lower.

Compaction interacts with thinking differently. With the `compaction` field or a `compact_20260112` edit, the summary call uses the request's own `thinking` setting, within `max_tokens`. On requests where thinking is on, the developer should size `max_tokens` with that summary call in mind.